**Q: Why won't the Claude Enterprise Plugins API touch the contents of repo-backed marketplaces? It feels like a missing feature.**

The restriction exists because the change wouldn't last. A marketplace whose source is `github`, `gitlab` or `public_git` gets its plugins by synchronizing from a Git repository that the marketplace's owner connected. If you uploaded files there or deleted a plugin, the next synchronization would undo it.

That leads to two rules. Nothing can be uploaded to a synchronized marketplace, and the Plugins API cannot delete the plugins inside one. To fix a skill's wording or retire a plugin, make that edit in the connected repository and let the synchronization carry it over. Marketplaces with the source `manual` are the ones that take uploads.